`ant__` at the start of a custom tool's name has two effects on a Claude Managed Agents (beta) agent. First, the agent accepts only an update that sends `tools` with no `ant__` name in it, so the update that turns dynamic workflows on must also rename or remove the tool. Second, a new session whose agent has such a tool, judged after any overrides are applied, is refused with a 400. Sessions that already exist continue running.